**Tool runner compaction in Claude API version 2026-10-21 (TypeScript and Ruby SDKs)**

Client-side compaction was a feature of the tool runner in Anthropic's TypeScript and Ruby SDKs. Compaction means summarizing a conversation, and the client-side variety did it by having the SDK send one additional request. It is removed as part of the migration from Claude API version `2023-06-01` to `2026-10-21`. Its successor is server-side compaction, where the Claude API produces the summary itself. The TypeScript and Ruby SDKs are the ones this removal affects.